**Silent cache invalidator**

A silent invalidator is something in a Claude API request that changes the prefix between calls and so defeats prompt caching, which works by prefix match: any byte change invalidates everything after it. The usual ones are `Date.now()` in the system prompt, a UUID in the system prompt, non-deterministic key ordering, and a tool set that varies. The symptom is a read counter that remains zero over repeated requests meant to share an identical prefix. In the TypeScript SDK:

```typescript
console.log(response.usage.cache_read_input_tokens); // 0 on every repeat: look for an invalidator
```